Mei's client library has a generic retry helper that resends the earlier message with the same identifier. She is about to reuse it for resubmitting a tool call once the user has answered a server's question.

The helper needs a change for the ephemeral (stateless) tool workflow in the Model Context Protocol (MCP) proposal SEP-2322, "Multi Round-Trip Requests" (created 2026-02-03, Final). The retried call MUST use a different JSON-RPC `id` from the original. After an original call with `"id": 2`, a valid retry is:

```json
{
  "jsonrpc": "2.0",
  "id": 3,
  "method": "tools/call",
  "params": {
    "name": "get_weather",
    "arguments": { "location": "New York" },
    "inputResponses": {
      "github_login": { "action": "accept", "content": { "name": "octocat" } }
    },
    "requestState": "foo"
  }
}
```

The two requests are completely independent, so the server processing the retry needs nothing beyond what that request holds. The SEP is preserved as accepted, with authoritative requirements in the current MCP specification.